The pay figure written into an offer should be the confirmed compensation, checked with HR. It can be expressed per year or per hour, and the letter pairs it with one of three pay frequencies: bi-weekly, semi-monthly or monthly. The HR check is called for in the field reference table, while the salary sentence sits under the Compensation heading of the offer letter template in the job-post-builder skill of Anthropic's Small Business plugin.